To learn which level a stored Claude Tag value comes from, look up the same field name in a parallel object. For a Slack channel's instructions, an entry can look like this:

```json
{"type": "slack_channel", "slack_channel_id": "slch_011CZkZmRt4vNq8sHbYw2KdX"}
```

Six fields can be traced this way: `enabled`, `instructions`, `model`, `environment_id`, `guest_policy`, and `reply_mode`, the same six that appear under `settings`. The parallel object is `sources`, returned on channels and workspaces by the Claude Tag API, a beta that lets Claude Enterprise organizations manage Claude as a Slack teammate.